A product designer gets a new laptop on Monday and wants to bring her Claude Desktop projects and history along.

On third-party (3P) deployments, her administrator can turn on `exportEnabled` (boolean, default false) inside `claudeAiImport`. She can then export her Claude data on the device as a zip file and import it on the new machine. The attribute has no effect unless import is enabled too, and it does not cover the `/export` command.

```json
{ "claudeAiImport": { "enabled": true, "exportEnabled": true } }
```

The zip can contain sessions, projects and their files, memory, scheduled tasks, saved skills, and uploaded plugins. It can also hold artifacts other than live artifacts, some app preferences, and local MCP (Model Context Protocol) server commands. Any passwords or API keys in these are included, so she must treat the file as sensitive data.